# Decision Guide: Which Eval Query Should Be Added Next?

Eval queries are labeled user prompts that test whether an Agent Skills skill triggers, that is, whether an agent loads its `SKILL.md`. The cases below use a CSV analysis skill and help locate the gap in an existing set.

## Gaps among should-trigger queries

These queries probe whether the skill's `description` captures its scope, which requires variety.

| If the current queries are all... | Then add... |
|---|---|
| Formal and cleanly typed | Casual wording, typos or abbreviations |
| Explicit about the domain, like "analyze this CSV" | A need stated indirectly, like "my boss wants a chart from this data file" |
| Terse, like "analyze my sales CSV and make a chart" | A context-heavy message with file paths, column names and backstory |
| Similar in complexity | Requests with more or fewer steps and decision points |

A set made up only of single-step tasks should gain multi-step workflows, and the reverse holds as well. Having both tests whether the agent notices the skill's relevance when the CSV analysis is buried inside a larger chain of work.

## Keep or replace a should-not-trigger query?

- **Replace** "Write a fibonacci function". It is so plainly unrelated that it tests nothing.
- **Replace** "What's the weather today?". With no keyword overlap, it is too easy.
- **Keep** "I need to update the formulas in my Excel budget spreadsheet". It shares the ideas of spreadsheets and data, while the actual job is Excel editing and not CSV analysis.
- **Keep** "can you write a python script that reads a csv and uploads each row to our postgres database". A CSV is involved, but moving rows into Postgres is database ETL (extract, transform, load) work and not analysis.